# Code review: a Claude apps gateway policy change for a developer shared by two teams

**Context.** This Claude apps gateway deployment on AWS attributes Amazon Bedrock spend by team. Each team's model id in `gateway.yaml` maps to its own application inference profile, and a policy pins each identity provider (IdP) group to its id. One developer now works for both the platform and data teams.

**Proposed entry under `managed.policies`:**

```yaml
    - match: {groups: [team-platform, team-data]}
      cli: {availableModels: [platform-claude-opus-4-8, data-claude-opus-4-8], enforceAvailableModels: true}
```

**Comment 1 (blocking).** This grants far more than one person needs. With both team groups in a single policy's `groups`, every member of either team can bill either team's profile. Please match on a dedicated IdP group for the pair instead, and order the list as pair, single teams, catch-all:

```yaml
managed:
  policies:
    - match: {groups: [team-platform-and-data]}
      cli: {availableModels: [platform-claude-opus-4-8, data-claude-opus-4-8], enforceAvailableModels: true}
    - match: {groups: [team-platform]}
      cli: {availableModels: [platform-claude-opus-4-8], enforceAvailableModels: true}
    - match: {groups: [team-data]}
      cli: {availableModels: [data-claude-opus-4-8], enforceAvailableModels: true}
    - match: {}
      cli: {availableModels: [claude-opus-4-8, claude-sonnet-4-6], enforceAvailableModels: true}
```

**Comment 2.** The gateway applies only the first matching policy by default, so the `team-platform-and-data` entry is the one this developer will get. Any further settings in the `team-platform` and `team-data` policies should be copied into it.

**Comment 3.** Keep the `match: {}` entry at the end. If it is removed, a developer who matches no policy gets every model in the catalog and can bill either team's profile.